Two values in the path tell Google Cloud where a Claude token counting call belongs on the Google managed platform: a project and a location. In Anthropic's curl request for this beta operation, which sizes a Message in tokens without generating it, the location segment reads `locations/global`. The project is not typed out. It comes from an environment variable expanded inside the address:

```bash
/v1/projects/$ANTHROPIC_VERTEX_PROJECT_ID/locations/global/publishers/anthropic/models/count-tokens:rawPredict
```

The variable holding the Google Cloud project ID is `ANTHROPIC_VERTEX_PROJECT_ID`.